**Nobody on the team paused our Managed Agents deployment, so who did, and how do I find out why?**

The API did. When a run of an `anthropic_beta_deployment` fails in a way that retrying won't fix, such as when its environment or vault was archived or deleted, the API pauses the deployment. In the Anthropic Terraform provider, the read-only `status` attribute then shows `paused`, and `paused_reason` tells you why.

Recovery is up to you, because Terraform doesn't resume a paused deployment. Read `paused_reason`, fix the cause that it points to, and only then unpause the deployment.